**Q: We just filed a complaint in federal court. What early-case timing does the legal-clinic plugin list for serving the defendant and for the Rule 26(f) conference?**

Both appear in the federal plausibility bands of the legal-clinic plugin, from Anthropic's claude-for-legal repository. Rule 4 service of process is put at 90 days after the complaint is filed, citing Federal Rule of Civil Procedure (FRCP) 4(m), with a note that the court may extend it. The Rule 26(f) conference is placed before the scheduling order, typically about 21 days before Rule 16, citing FRCP 26(f), with a note that local rules vary.

The plugin treats these as plausibility windows for catching gross arithmetic errors in a student's dates. Local rules must always be confirmed, since the bands do not substitute for the court's own rule.